**A smaller Claude model passed my eyeball test and costs less. Fine to swap it in quietly and mention it later?**

Don't do it quietly. Model choice is a tradeoff lever in Claude API cost optimization, along with budgets, effort and multi-model architectures, which means the savings are bought with some quality. A lever of this kind should be presented together with its measured quality cost and adopted only after an explicit decision to accept that cost. A glance at a few outputs isn't a measurement.

Run your eval on both models and show the savings next to the accuracy change. Compare cost per completed task as well, because a cheaper model that fails still bills its tokens and then the retry. The aim is that accuracy never drops unnoticed.